For the compliance file, each rebalance needs a books-and-records document covering four things: the client's objective or investment policy statement (IPS) reference, the drift and its cause, the changes along with what each one addresses, and the tax impact that was considered. A household without tax-advantaged accounts has that fact recorded too. In Claude for Financial Advisors, the document follows `templates/rebalance-rationale-memo.md`, with headings and line labels unchanged. It is the rebalance rationale memo, produced in Step 5 of the portfolio-rebalance-review skill.